**Brandon Jung's prediction about specialized Claude models**

Brandon Jung, VP of Ecosystem at the AI coding assistant company Tabnine, made a forecast in Anthropic's case study of Tabnine: "In a year, big banks and large companies will have 10+ different specialized Claude models." The statement is Jung's prediction at the time of the case study. It accompanies Tabnine's vision of development teams using multiple specialized AI models for different coding tasks.